# What counts as an edit under preserved thinking

Preserved thinking on the Claude API, used by models including Claude Mythos 5.2 and Opus 5.5+, ties each `thinking` block to the conversation that came before it. When the transcript returns in a later request, the API recomputes a record of `system`, `tools` and the earlier messages, and requires it to match the record in the block's `signature`. This conversation check is not a comparison of raw request text. It disregards a defined list of differences and treats all others as edits.

Some ignored differences concern the request's form. The order of keys in a JSON object has no effect, and neither do `cache_control` markers. Request parameters that sit outside `system`, `tools` and `messages` play no part in the comparison.

Others concern how text is packaged. A message whose content is a plain string equals the same message expressed as a single text block. Whitespace at the start or end of a text block is disregarded, as are text blocks made only of whitespace. The leniency stops at the edges of the block: altering whitespace in the interior of the text is an edit.

Tool definitions are compared as a set keyed by name. An application that sends the same tools in a different array position on each request still passes.

Content that carries meaning gets no such allowance. A changed value in `tool_use.input`, reworded or trimmed tool-result text, and different image bytes each count as an edit, along with any other difference missing from the ignore list. One such edit to an earlier turn invalidates every thinking block after it.